"Difficulty comes from the problem, not the prompt" is a per-case check in an eval audit. It asks whether cases that look hard are merely worded obscurely. When they are, the score measures prompt-deciphering instead of the intended ability. The suggested fix is to state the problem plainly and let the problem itself be hard.